**What has to exist in a Claude Code mod's directory**

An entry point, a file that points to it, and a manifest make up the required set for a Claude Code plugin directory that works as a mod. The entry point is called the hooks module, and `hooks/register.js` is one possible name for it. The pointer is `hooks/hooks.json`. The manifest is the ordinary plugin one, `.claude-plugin/plugin.json`, and being a mod doesn't make any additional field in it mandatory.